**Q: How do I tell real conversation turns from background calls like title generation at my gateway?**

Check `x-claude-code-request-class`, one of Claude Code's gateway hint headers (v2.1.273 or later). When hint headers are on, it's sent on every request with one of these values:

- `main`: a turn of the main conversation
- `subagent`: a turn of a subagent
- `workflow`: an agent running inside a workflow
- `compaction`: the summarization request that compacts a conversation
- `auxiliary`: side requests such as session titles, classifiers, and summaries

Title generation therefore shows up as `auxiliary`. Hint headers are on by default only for direct Anthropic API connections. For a custom base URL or another backend, set `CLAUDE_CODE_GATEWAY_HINT_HEADERS=1`.